Projects were the only thing in Claude that could take tags until December 11, 2026. On that date Anthropic announced the beta of tags on chats and sessions for Claude Enterprise, which extended tagging to chats, Claude Code sessions, and Cowork tasks. A tag on one of these holds a value such as the cost code CC-1042, and admins can view spend by tag.